**I'm writing a verifier for Anthropic's Access Transparency transparency log. The Activity Feed already gives me `organization_uuid`, so can I just build the expected origin from that?**

Don't. The feed's value is the same, but it comes from the API you are checking. In the transparency log (beta, part of the Claude Compliance API), the origin is the fixed string that names your log in each signed checkpoint, and your UUID is what makes a checkpoint yours.

Copy the UUID from the Organization page in the Claude Console, at `platform.claude.com/settings/organization`, then assemble the origin on your side:

```text
axt.anthropic.com/<organization UUID>
```

Apply the same rule to the finished origin string: construct it yourself and never adopt it from an API response.